**Where a Windows machine keeps Claude Code's administrator policy**

At a freight company, Hannah is writing a script that reports which Windows desktops already have administrator rules for Claude Code. The company runs Claude Desktop on third-party (3P), and she has to add a key to those rules next week. She needs exact paths to test.

The rules are Claude Code managed settings, a policy separate from the Claude Desktop configuration and stored in different locations. On Windows there are two places for her script to inspect:

- the file `C:\Program Files\ClaudeCode\managed-settings.json`
- the `Settings` registry value under `HKLM\SOFTWARE\Policies\ClaudeCode`

Any files in a `managed-settings.d` folder in the same directory as the file also count. The script should report both places, because when a machine has the registry value as well as files, Claude Code by default ignores most keys in the files.